The Sequence connector for Claude can inspect billing setup, one of the key features in its Claude marketplace listing. Claude uses it to explore billing schedules, products and price lists in Sequence to show how customers are billed. The connector's billing setup tools include `getBillingSchedule`, `listBillingSchedules`, `getProduct`, `listProducts` and `listPrices`.